Consider a coding agent whose Messages API requests pass `top_k`, `top_p` and `temperature`, and whose next model is Claude Opus 4.7. All three parameters come out of the requests because they are a breaking change there, and the same is true for Claude Opus 4.8. For coding and agentic use cases on either model, the suggested place to begin with `output_config.effort` is `xhigh`. Both the removal and the recommendation come from the `claude-api` Agent Skill when you run `/claude-api migrate`.